**Routing rules can move a former Primary Owner to another organization**

A person in Claude for Government can end up in a different organization after losing the Primary Owner role, because routing rules are then able to move them. Administrators are told about this outcome in advance. Release 2026.11.19.1 added the message, a warning displayed before the Primary Owner role is taken away from someone.